A software asset manager keeps track of the licensed tools his company runs, several of them from HCLSoftware, and he wonders whether Anthropic's AI will appear inside those tools. In some it was planned to. As part of the partnership between Anthropic and HCLTech announced on October 21, 2026, HCLSoftware became an Anthropic independent software vendor (ISV) partner. It was to embed Claude in select products across four areas: cybersecurity, automation, business process applications, and application development. The word "select" matters for his inventory, because the commitment covered chosen products and not the whole catalog. The first ones named were HCL BigFix, HCL AppScan, and the Actian AI analyst, so he can begin by checking whether his company holds licenses for any of those three.